**My understanding is that the middle-button click in the Claude Messages API's `computer` toolset falls back to the cursor's position when no coordinate is given. Have I got that right?**

You have. The `middle_click` tool clicks the middle mouse button at the specified (x, y) pixel coordinate, or at the current cursor position if `coordinate` is omitted. Its input type is `ComputerMiddleClickInput`, and a call to it is represented by a `ComputerMiddleClickToolUseBlock` whose `name` is `"middle_click"` and whose `toolset_name` is `"computer"`. The `left_click` and `right_click` tools in the same toolset treat a missing `coordinate` the same way, each with its own mouse button.